Technicians at a lift-maintenance company photograph wiring diagrams, and an app asks Claude to work out the likely fault and return a JSON record. The developer is comparing three models and wants the prompting advice for both the images and the output.

Anthropic's model-specific prompting guides list these as differences for certain models only:

- "Prompting Claude Sonnet 5.5" lists JSON output on reasoning tasks and complex visual inputs, as differences from Claude Sonnet 5.
- "Prompting Claude Haiku 5.5" lists JSON output with your own tools, as a difference from Claude Haiku 4.5.
- "Prompting Claude Opus 5.5" lists tools for complex visual inputs, as a difference from Claude Opus 5.

Of the three, the Claude Sonnet 5.5 guide names both parts of this job. The Claude Haiku 5.5 topic applies if the app supplies its own tools.